The craftsmanship requirements of the algorithmic-art skill, found in `skills/algorithmic-art/SKILL.md` in Anthropic's anthropics/skills GitHub repository, set the quality bar for the p5.js generative art that Claude writes under the skill. They instruct Claude to create algorithms that feel as if they emerged through countless iterations by a master generative artist. Every parameter is to be tuned carefully, and every pattern should emerge with purpose. The skill states the aim in these words: "This is NOT random noise - this is CONTROLLED CHAOS refined through deep expertise."